**Google offers Claude two ways, and I keep mixing them up. Does it matter for changing tools mid-conversation?**

It matters. The beta `inline-tools-2026-09-15`, which lets you define a tool inside a message, is documented for Claude Models on Google Cloud (Anthropic managed), along with the Claude API, Claude Platform on AWS and Microsoft Foundry. Google Cloud Vertex AI is a separate platform and is absent from that list.

The other beta, `mid-conversation-tool-changes-2026-07-01`, covers by-reference tool changes and reaches further: those same four platforms, plus Google Cloud Vertex AI and Claude in Amazon Bedrock (`bedrock-mantle`). On the Anthropic-managed Google offering, both betas are documented. On Vertex AI, only the by-reference one is.